**The merge rule for tool results (Claude async tools)**

The merge rule applies when the latest tool results in a Messages API history have no response from Claude after them. Fresh results then go into that same `user` message. If the message already holds a result for the same call, the newer result takes the older one's place, and results for other calls are added beside it. The rule does not apply once a response from Claude follows the last results, and in that case a new `user` message is appended.